A fact-checking tool for a newsroom works on the Messages API, where it limits how many pages Claude opens and returns citations to them. The developer is porting it to Managed Agents and intends to copy this definition across unchanged:

```json
{
  "type": "web_fetch_20250910",
  "name": "web_fetch",
  "max_uses": 5,
  "citations": {"enabled": true}
}
```

Those settings don't carry over. Web fetch, the tool that retrieves webpages and PDFs for Claude, is part of the Managed Agents agent toolset and is on by default once the toolset is added. However, `max_uses`, `citations` and `cache_control` are not available there.

Managed Agents does accept domain lists (with no paths) and `max_content_tokens`, both placed on the toolset's `web_fetch` entry. If the product depends on the fetch tool's `citations` setting or its `max_uses` cap, the Messages API is the fit, because both go on the `web_fetch` tool in the request's `tools`.